**Reference table: thinking settings that the Claude API rejects with a 400**

Extended thinking lets a Claude model reason before answering. It is configured with the `thinking` parameter, written in the Ruby SDK as a hash. Adaptive thinking is `{ type: "adaptive" }`; the earlier style sets a token budget with `budget_tokens`. Several combinations fail, and which ones depends on the model version.

| Setting sent | Models | Result |
|---|---|---|
| `budget_tokens` | Fable / Mythos 5/5.1/5.2, Opus 4.7+, Sonnet 5+ | 400, since the field is removed |
| `budget_tokens` | Opus 4.6, Sonnet 4.6 | Deprecated; use adaptive thinking |
| `{ type: "disabled" }` | Claude Opus 5.6, Claude Sonnet 5.6, Claude Opus 5.5 | 400 at every effort level |
| `{ type: "disabled" }` with effort `xhigh` or `max` | Claude Opus 5 | 400 |
| `{ type: "disabled" }` with effort `high` or lower | Claude Opus 5 | Accepted |

Effort here means the `output_config.effort` setting.

The repair for a rejected budget is to send `thinking: { type: "adaptive" }`, which is the mode to use on Fable / Mythos 5/5.1/5.2, Opus 4.6+ and Sonnet 4.6+. On Claude Opus 5.6, Claude Sonnet 5.6 and Claude Opus 5.5, thinking is always on, so leaving the parameter out gives the same result. Claude Opus 5 also runs adaptive thinking when the parameter is omitted, although Opus 4.8 and 4.7 did no thinking in that case.

Budgets still belong on older models, which take `thinking: { type: "enabled", budget_tokens: N }`. There, `N` must be at least 1024 and must stay below `max_tokens`.